A university IT administrator, Dmitri, knows that the research groups have created about 70 agents on AWS. His overview page shows exactly 20, every time, and he suspects that something is cutting the list short.

What he sees is the default page size of the List Agents endpoint in Claude Managed Agents on Amazon Bedrock (beta). The optional `limit` query parameter sets the maximum number of results per page. It defaults to 20 and can go up to 100. For 70 agents, Dmitri raises it to the maximum:

```
GET /anthropic/v1/agents?limit=100
```

Since 100 is the ceiling, a larger `limit` is not the answer once the groups pass a hundred agents. At that point his page has to read the `next_page` cursor from each response and send it back as the `page` query parameter until no cursor is returned.